**Attaching the Claude Desktop preview to a server you run yourself**

If you start your dev server on your own and only want to see it in the Code tab of Claude Desktop, Claude doesn't have to launch anything. It can attach the preview to the running server. To get this behavior, leave the start command out of the server's entry in the `configurations` array of `.claude/launch.json` and give its address in `url`:

```json
{ "name": "my-app", "url": "https://app.localhost:3000" }
```